**Q: Shared company profile vs. per-plugin settings in claude-for-legal: what goes where?**

The `cold-start-interview` skill of the `employment-legal` plugin (anthropics/claude-for-legal) draws the line this way. The shared profile, `~/.claude/plugins/config/claude-for-legal/company-profile.md`, holds nine items: practice setting, company name, industry, what the company sells, size, jurisdictions, regulators, risk appetite and escalation names. If that profile exists, the skill says those questions should not be asked again. Plugin-specific matters stay with each plugin; the skill's examples are playbook positions, review framework, house style and supervision model. Those are the questions that continue after the shared profile is confirmed.